Typing `--help` gives different results in the two languages: the Python script `run.py` handles it itself, while the TypeScript script `run.ts` parses no options and forwards it to the model. The reason is that the entire command line counts as the task. A run looks like `python run.py "Open example.com and tell me the heading"` or `npm run start -- "Open example.com and tell me the heading"`, and the output shows the model's tool calls and then its final answer as they come in. Both scripts belong to the Browser Toolset Quickstart in anthropics/claude-quickstarts.